**Got a `403`, fetched a new token, still `403`. Is the token bad?**

*I've always read `403` as "invalid credentials." This is single sign-on against our self-hosted Claude Managed Agents server.*

On this server a `403` at sign-in points to role mapping. None of the groups in your token matches a `roles` entry in the issuer's settings, and the server's log line for the request contains `token holds no role`. Compare the token's groups with the configured entries, because a new token carrying the same groups fails the same way.

A token that fails a check produces `401` instead. Search the log for `oidc token` in that case, and the matching line states the reason for the rejection.